Turn off the memory store in a Claude API application, rerun the eval, and watch the score. A drop is the expected result if the score depends on that store. Turn it back on and read the transcripts for evidence that it is used. Little movement in both conditions shows that the eval does not measure what you intend to change. The procedure applies equally to a tool or an instruction file, and it confirms that the mechanism is wired.